A fourth-grade teacher asks for a multiplication lesson without saying which math program his school uses. He doesn't want a plan full of routine names from a curriculum he may not teach.

The `k12-lesson-plan-creation` skill (anthropics/k12-teacher-skills) consults Illustrative Mathematics (IM) lessons through the Learning Commons Knowledge Graph, and it includes a curriculum-terminology check. A teacher who has not confirmed IM must not receive IM-specific terminology in the lesson or in chat, which is the same rule as the Copyright guardrail in the skill's SKILL.md.

When IM isn't confirmed, the skill has Claude scan its working notes before proceeding. The notes must contain zero mentions of "Illustrative Mathematics," "IM," any MLR name (MLR 1–8), "Compare and Connect," "Stronger and Clearer Each Time," or any IM lesson or activity title. Claude removes any that remain.